**Glossary: the engineering around Devin's models**

Cognition builds Devin, an autonomous AI software engineer. These terms come up in Anthropic's Q&A with Cognition CEO Scott Wu and co-founder and CPO Walden Yan.

**Harness.** The engineering that surrounds the model, which Wu listed as prompts, tool definitions, context management, trajectory monitoring, and guardrails. Each is tuned to the specific model behind it. Whenever Cognition changes which model handles which part of the workflow, the harness has to change as well.

**Model integration surface.** The area that Cognition keeps stable while the underlying mix of models evolves, which Wu called a constant engineering investment. He put the number of engineers working on it at roughly 50 to 70 across the full product.

**Trajectory monitoring.** Detecting when an agent is going off track and steering it back. It is one of the harness components.

**VM sandboxing.** The virtual machine setup for the agent's work. Wu said Cognition has rebuilt it many times. The question he posed was how fast the VM is ready from the moment the agent is kicked off, and he called that a really hard problem. Spinning up the machine is not enough, since the agent has to start with the latest code, the latest dependencies, and the right repos.

**Third-party MCPs.** What Yan said Cognition was seeing the new Claude models get quite good at using in order to look at logs and incidents. He raised the point while arguing that much of software engineering is maintenance and bug fixing, not building new software, so having Devin automatically start responding to bugs would be "massively helpful."